**Reply to a colleague: "How can one sentence produce a whole digest?" (Field monitor, Claude Managed Agents)**

Hi Kenji,

You asked why the Field monitor deployment says so little. Its `initial_events` list holds one `user.message` with this text:

> Run your scan for the past 7 days and write this week's digest.

That message only starts the run. The lasting instructions are in the Markdown body of `agent.md`, which covers sources, clustering, signal rules and the Notion output.

The body is organized as five steps. The agent is told to search for posts in the window, cluster them by theme, write up each cluster, list the people behind the most discussion, and finish with a dated digest page in Notion under the team's field-watch database.

On your question about where it looks: step one names arXiv, Hacker News and lobste.rs, plus high-signal blogs, meaning OpenAI, Anthropic, DeepMind and the well-known substacks. A post qualifies when it matches the topic and was published inside the lookback window. The window defaults to 7 days, the same span the kickoff message asks for.

For the last step, the frontmatter connects Notion as an MCP (Model Context Protocol) server reached by URL:

```yaml
mcp_servers:
  - name: notion
    type: url
    url: https://mcp.notion.com/mcp
```

An entry in `tools` refers back to it by name:

```yaml
  - type: mcp_toolset
    mcp_server_name: notion
```

Compare the two snippets and you will see that `mcp_server_name` holds the same value as the server's `name`.

Best,
Amara